**Q: Our Claude Code `policyHelper` definitely returns every limit from our Claude Desktop policy, I've triple-checked, yet users still see "Your organization's policy isn't fully applied on this computer." What else could it be?**

Check the Claude Desktop version and update to 19.56994.0 or later. A `policyHelper` is one of the things that can supply Claude Code's managed settings on a device. Claude Desktop versions earlier than 19.56994.0 report a replaced policy whenever a helper supplies those settings, even when the helper's output contains every limit. The same behavior on earlier versions affects sessions over SSH and in WSL, not only sessions that run directly on the device.